**We already have an eval suite, but I keep guessing at which model and settings to run in production. Did Anthropic ever do a workshop on choosing more systematically?**

Yes. The Code with Claude workshop *Picking the Right Model* lives in the `rightmodel/` directory of anthropics/cwc-workshops on GitHub. It uses a Claude Code skill for two jobs. The skill audits an LLM eval suite, and it sweeps that suite across different models and inference parameters, namely extended thinking and effort. The aim is to find the configuration with the best quality per dollar and the best quality per second, so the comparison covers both cost and speed. The repository is not maintained.